Four separate concerns explain why the Zoom Windows Meeting SDK nests its singletons four levels deep, according to the navigation guide in the Zoom plugin of the knowledge-work-plugins repository from Anthropic. Performance, meaning bulk operations instead of N individual calls, belongs to the batch helpers at Level 4. Role-based access, where a host and an attendee get different helpers, is the job of Level 3. Feature grouping, one controller for each domain, defines Level 2. Lifecycle management sits at Level 1, whose services are created a single time and destroyed during cleanup.